# Questions platform teams ask about OpenTelemetry support in the Anthropic SDK

The Anthropic SDK can create OpenTelemetry spans in your application for the requests it sends. The feature is called SDK tracing, and these answers cover where it works.

**Does our choice of Claude model affect it?**
No. Every model supports SDK tracing. A service that switches from `claude-opus-5-6` to `claude-haiku-4-5-20251001` still qualifies for it.

**So what does limit availability?**
The combination of platform and API. There are seven platforms and two APIs to consider, the Messages API and Managed Agents.

**We only call the Messages API. Is any platform excluded?**
None is. All seven support SDK tracing for the Messages API, on all models.

**Which platforms add Managed Agents?**
Three of them: the Claude API, Claude Platform on AWS, and Claude Models on Google Cloud (Anthropic managed). On each, SDK tracing is available for the Messages API and for Managed Agents, again with no model restriction.

**And the remaining four?**
Amazon Bedrock, Amazon Bedrock (bedrock-runtime), Claude Models on Google Cloud (Google managed), and Microsoft Foundry list a single supported API for SDK tracing, the Messages API.

**A colleague says, "We're on Google Cloud, so Managed Agents tracing works." Is that right?**
It depends on the words in parentheses. Two offerings share the name Claude Models on Google Cloud:

| Offering | Messages API | Managed Agents |
| --- | --- | --- |
| Anthropic managed | Available | Available |
| Google managed | Available | Not listed |

Find out which of the two your project uses before you plan dashboards around Managed Agents spans.

**We use Microsoft Foundry for one product and the Claude API for another. Can both be traced?**
Both can have their Messages API calls traced by the SDK. Only the Claude API product has SDK tracing support for Managed Agents.